A 5% difference looks exaggerated when a bar runs from 95 to 100, which is why bar charts must begin at zero without exception. Line charts get more latitude: a baseline other than zero is allowed when the range of variation is meaningful. Both rules are accuracy principles in the data-visualization skill, published by Anthropic as part of the Data Analyst plugin in anthropics/knowledge-work-plugins.